**Hearing about overridden policy without asking for screenshots**

Ingrid monitors several hundred computers for a university department. Her method for spotting an overridden Claude Desktop policy was to ask staff to send screenshots of any odd notice, and few did.

Her telemetry collector can receive the news directly. If she sets `otlpEndpoint` in Claude Desktop, the collector gets a `desktop_local_policy_check_failed` event when a limit from the organization's policy is missing from the Claude Code managed settings applied on a device. The event arrives under the `service.name` value `claude-desktop`, so she filters on that value and the event name.

One setting suppresses it: with `otlpDesktopLogLevel` set to `off`, the event isn't received. The underlying check requires Claude Desktop 5.1231.0 or later. WSL sessions report through a different event, `desktop_ssh_policy_check_failed`, and sessions over SSH also have their own check.